**Create a Message (beta): the body shared across cloud platforms**

Create a Message, the beta Messages API endpoint, has the same example body on Claude Platform on AWS, both Google Cloud options and Microsoft Foundry. The exception is Google Cloud (Google managed), which drops `model` and adds `"anthropic_version": "2026-10-21"`. A shortened form of the body:

```json
{
  "max_tokens": 1024,
  "messages": [{"content": "Hello, world", "role": "user"}],
  "model": "claude-opus-5-5",
  "stream": false,
  "system": [{"text": "Today's date is 2024-06-01.", "type": "text"}],
  "thinking": {"type": "adaptive"},
  "tools": [
    {
      "input_schema": {
        "type": "object",
        "properties": {"location": {"type": "string"}},
        "required": ["location"]
      },
      "name": "name"
    }
  ]
}
```